Developers looking for an API key for Claude Models on Google Cloud (Anthropic managed) will not find one, because none exist on this platform. The Claude Console has no ability to issue keys for this organization, and calls are authenticated with Google credentials instead. Exporting an Anthropic key, token or URL from another setup changes nothing for the platform's beta SDK clients, which disregard `ANTHROPIC_API_KEY`, `ANTHROPIC_AUTH_TOKEN` and `ANTHROPIC_BASE_URL`.